**Q: In the orchestration-mode example for the Claude API, what actually happens to each subtask the model hands out? Is it a single cheap call?**

It is a full agent loop. Orchestration mode is a session-level switch you build yourself, under which the model fans work out to parallel subagents through a custom tool named `Workflow`. In the Python version, every subtask string goes to a function called `run_subagent`, which runs a small nested conversation with two tools: bash for checking facts and a custom `report_findings` tool for delivering the result.

Subagents aren't downgraded either. Each request passes `output_config={"effort": EFFORT}`, the same constant the main loop uses, which the example sets to `"xhigh"` alongside the model `claude-opus-5-6`. Effort is set at the top level of the request there, which needs no beta header.